**Prioritizing fixes for the Anthropic Python SDK v2: what breaks at runtime first**

When a Python codebase moves to `anthropic` 2.0.0, the changes below fall into two groups of different urgency. SDK v2 sends `anthropic-version: 2026-10-21` with each request, including from its Amazon Bedrock and Google Cloud clients, whereas earlier releases sent `2023-06-01`.

**Fix before release: these fail when the code runs.**

- Calls to `MessageParam(...)` or `BetaMessageParam(...)`. Each name is now a union of per-role types, and calling it raises a `TypeError`. Replace the call with an annotated dict:

```python
message: MessageParam = {"role": "user", "content": "Hello"}
```

- Classes that inherit from either name. These raise a `TypeError` too. Inherit from a role's type, for example `UserMessageParam`.
- Uses of `temperature`, `top_p` or `top_k`. The SDK no longer has these parameters, and a Messages or Message Batch request that sends one under `2026-10-21` gets a 400 error whatever its value, default included.

**Fix for a clean type check: beta messages.**

- `clear_at` and `output_config` belong to `BetaSystemMessageParam` alone. A type checker rejects them on a user or assistant message.
- `message["content"]` on a `BetaMessageParam` is reported by pyright, since a beta system message may have no `content`. Either call `message.get("content")` or rule out the system role first:

```python
if message["role"] != "system":
    content = message["content"]
```

**Leave as is.** Plain dict messages and annotations such as `list[MessageParam]` keep working.

On Amazon Bedrock, `2026-10-21` is available only for Claude 4.7 and later models, so calls there to models numbered 4.6 or lower stay on the current SDK version.